Schwab said on Anthropic's Claude for Financial Advisors page that its collaboration with Anthropic reflects its commitment to registered investment advisors (RIAs). In Schwab's words, that commitment is to helping RIAs "leverage innovation within the tools they already use, making it easier to serve clients, scale their practices, and grow with confidence." The firm tied the future of advisor technology to connecting trusted data, powerful intelligence and everyday workflows.